Each morning before the lifts open, a ski resort runs a program in which an agent compiles the slope report. The developer has just let the agent keep working during tool calls and is unsure whether the program's exit condition must be rewritten.

It can stay. The program drives a Claude Managed Agents session created with `async_tools={"type": "enabled"}`, and the usual idle-break gate still applies there: when a `session.status_idle` event is at `requires_action`, the client keeps reading the stream, and at any other idle it stops.

What has to move is the code that answers tool calls. The session stays `running` while anything else can continue, so an idle for a waiting call might never come. The snow-depth lookup should therefore be handled when its `agent.custom_tool_use` event arrives. Idles then decide only whether to go on reading or to exit.